**An outage longer than a minute and your running tools**

If requests to the Claude Messages API keep failing while a slow tool is at work, the unmodified sample Python async tool loop shuts that work down. It tolerates failures for usually less than a minute, more if the API names a wait time, and an error that the SDK never retries ends it without that grace. The cleanup that halts running calls lives in the loop's `finally` block. The window comes from the client's retry count:

```python
client = anthropic.Anthropic(max_retries=10)
```